**Troubleshooting shared trackers and other artifacts in Claude**

These entries cover artifacts in Claude, meaning items such as docs and trackers that Claude builds from a chat and that a team can share. What you can make and share depends on your plan.

**A teammate I just added needs to check off tasks on our tracker.**
Check the person's role. Anyone added to a shared artifact such as a tracker begins as a commenter by default. To let the teammate check off tasks or enter information, make them a contributor.

**I want people to fill in the tracker, but not to change the tracker itself.**
The contributor role fits this case. Contributors enter information and check off tasks, and they are not able to make changes to the tracker itself.

**Someone left a comment asking for a change, and I don't want to make it by hand.**
Ask Claude to make the update, which you can do right from the comments. Claude can change the content of the artifact.

**The comment is only about appearance, and I'm worried about the task statuses.**
Claude can change things like the style while it leaves the actual content and statuses untouched. If a teammate asks for different colors, for example, ask Claude for that styling change.

**I can't find a tracker that a colleague shared with me.**
Go to the artifacts tab. It gives access to artifacts that have been shared with you and to all the ones you made yourself. The same tab lets you start a new artifact from a template.